Five analysts at a market research agency want to try Claude through the agency's AWS account for a short pilot. Their administrator, Hana, has generated an Amazon Bedrock API key and wants the quickest setup with nothing extra on the laptops.

Bearer token authentication in Claude Desktop on 3P, the third-party inference deployment, fits a single-team proof of concept. In the **Bedrock credentials** card of the in-app configuration window, Hana fills in:

- **Credential kind**: **Static API key**
- **AWS region**: for example, `us-west-2`
- **AWS bearer token**: the Amazon Bedrock API key

**Bedrock base URL** and **Bedrock service tier** are optional, and the AWS profile and SSO fields are hidden. The key's IAM principal must be allowed `bedrock:CallWithBearerToken`, or requests return an authorization error. The key is a shared, long-lived secret with no per-user CloudTrail identity, so it is not recommended for broad rollout.